**Repair exercise: connection strings before upgrading self-hosted Claude Managed Agents from 0.17.0**

A deployment on release 0.17.0 has these database settings. Find the faults before reading the answers.

```text
store.database_url:          postgres://cma:secret@db1.example.com:5432/agents?port=6432
store.control_database_url:  postgres://ops:team:secret@db1.example.com:6432/control
store.listen_database_url:   host=a,b,c port=5432,6432 password=pa\ss user=cma
```

**First string.** The query, the part after `?`, gives port 6432 while the rest of the URL gives 5432. A query can't name a different user, password, host, port, or database. Keep the query's value and delete `:5432`.

**Second string.** The intended username is `ops:team`, and a username can't contain `:`. The string also reaches the `control` database. In an upgrade from 0.17.0 or earlier, `store.control_database_url` and `store.listen_database_url`, if set, must point at the same database as `store.database_url`, or the migration or the server fails. This URL has to target `agents`.

**Third string.** Three hosts are paired with two ports, but the choice is a single port or one port for each host. The `user` key follows `password`, so the password needs single quotes, and its backslash needs escaping: `password='pa\\ss'`. A quote inside it would need a backslash too, and `sslpassword` follows the same rule. Confirm that these hosts also lead to the `agents` database behind the first string.

**What was already fine.** The first URL places its password after the username. The other accepted places are the `password` key and `PGPASSWORD`, and `password=` must never appear inside another value.

The port, query, and credential rules decide whether the server starts after an upgrade from any release, not only from 0.17.0.